**Self-test: configuring Anthropic for a SPIRE workload**

These exercises concern Workload Identity Federation, in which a workload exchanges its JWT-SVID (a signed SPIFFE identity token) for a Claude API access token. Exercises 1 to 3 use this federation rule.

```json
{
  "name": "spire-inference-worker",
  "issuer_id": "fdis_...",
  "match": {
    "subject_prefix": "spiffe://prod.example.com/ns/inference/sa/worker",
    "audience": "https://api.anthropic.com"
  },
  "target": { "type": "service_account", "service_account_id": "svac_..." },
  "workspace_id": "wrkspc_...",
  "oauth_scope": "workspace:developer",
  "token_lifetime_seconds": 600
}
```

**1. Which token claims does `match` test?** It tests `sub`, the SPIFFE ID, through `subject_prefix`, and `aud` through `audience`. The audience is the value that the spiffe-helper sidecar was configured to request.

**2. The match must follow a pattern that neither an exact ID nor a trailing `*` can express. What is the tool?** A Common Expression Language (CEL) `condition` handles it. `subject_prefix` sees SPIFFE IDs as opaque text.

**3. What lasts 600 seconds?** The Anthropic access token does, and the SDK refreshes it automatically. The setting does not apply to the JWT-SVID.

**4. Which resources accompany the rule, and how are they created?** A federation issuer (`fdis_...`) and a service account (`svac_...`) complete the set of three. In the Claude Console, **Connect workload** followed by **Custom OIDC** on the Workload identity page (`platform.claude.com/keys/workload-identity`) starts a wizard that creates them all. Sending the same values to the Admin API is the alternative.

**5. An issuer holds inline keys, and a BundlePublisher plugin is running on SPIRE Server. Is the job done?** It is not. With `format = "jwks"`, the `aws_s3`, `gcp_cloudstorage` or `k8s_configmap` plugin delivers the JWT signing keys to external storage on every rotation, which avoids exposing a public discovery endpoint. The issuer's inline keys must then be updated through the Admin API.